**Q: We're adding an "edit" button so users can fix an earlier message in their Claude chat. We send thinking blocks back with the history. Anything to watch for?**

Yes. On Claude models with preserved thinking, a Messages API request that alters earlier content can be answered with a 400 error when it also sends thinking blocks back. Rewriting a past message in place is that kind of alteration. While a conversation on those models is running, leave the history as it is and deliver the correction as a new message:

```python
messages.append({
    "role": "user",
    "content": "Correction: I meant the Perseverance rover.",
})
```

Prompt caching favors appending as well. An edit invalidates the cached segment it falls in and everything after it, whereas a new turn added to unchanged content reuses the cached segments.